With a demo two days away, a student named Arjun considers pasting his secret credential straight into the Android project, so that his study-group app can sign its own way into video meetings without a server.

The Android Join/Start Pattern rules that shortcut out. It is an example document in the Meeting SDK skill of the partner-built Zoom plugin, in Anthropic's knowledge-work-plugins repository, and its first guardrail reads: "Do not hardcode secret in app."

The pattern gives the signing work to the backend. When an attendee joins a Zoom meeting, the backend creates a short-lived SDK signature/JWT (JSON Web Token); the app then initializes the SDK, verifies that the init callback succeeded, and joins. When a host starts a meeting, the backend resolves the host token (`ZAK`) and a role-aware signature. Arjun needs a backend that creates the signature, and the secret stays out of his app's code.